**Choosing how to monitor a Claude application**

If all you want from a Claude Agent SDK application is token usage and cost, you can take both from the SDK response stream without exporting anything to a backend. A team that wants the data in an observability backend turns to the Agent SDK's OpenTelemetry export instead. For work on Managed Agents or the Claude API, the place to look is a separate guide, "OpenTelemetry for the Claude API", rather than the Agent SDK setup.